**`zoom-rest-api` and `zoom-mcp` in meeting automation**

`zoom-rest-api` is the primary skill listed in the Meeting Automation guide of the Zoom plugin, a partner-built Claude plugin in Anthropic's knowledge-work-plugins repository. The guide says to stay on the Zoom REST API when the main goal is deterministic backend automation. `zoom-mcp` is listed as the optional alternative for AI-driven tool workflows, and the guide routes to it instead when the main goal is AI-agent tool invocation, with natural-language meeting management given as the example.